`egress.gateway_proxy_address`, `egress.ca_cert_file`, and `egress.gateway_key_file` have no default, and a self-hosted Claude Managed Agents server needs all three when the egress gateway is enabled. The first is the `host:port` at which sandboxes reach the gateway's proxy port. The second is the path of the PEM certificate of the gateway's certificate authority. The third is the path of a file holding the key that the gateway presents to the server. A fourth setting, `egress.gateway_listen`, does have a default: `:8410`, which listens on every interface and serves only the gateway.